An energy analyst at a paper mill wants each machine in the plant model to show an efficiency figure that is worked out from other values and not typed in by hand. The calculate-properties component of the Timebase Atlas plugin, found on the Claude marketplace, adds calculated properties to a Timebase Atlas domain or library. Its method begins with writing a function, which is a typed signature with a C# body. The function is then wired to a property with a Calculated strategy in an instance map, the `.map.json` definition that populates a domain with instances. After that the component compiles. For the analyst, the efficiency formula would go in the function's C# body.